**Q: I maintain an open-source driver for Claude's SDK browser toolset, and I can't predict which platform my users call Claude from. What's a sensible default model for the examples?**

Choose from the six models that every supported platform lists: Claude Opus 5.5, Claude Opus 5, Claude Opus 4.8, Claude Sonnet 5.5, Claude Sonnet 5 and Claude Haiku 5.5. They have beta support for the browser and computer toolsets (Python and TypeScript SDKs, Messages API) on the Claude API, Amazon Bedrock, Claude Platform on AWS, both Claude Models on Google Cloud offerings, and Microsoft Foundry under either hosting.

The other models have gaps. Claude Sonnet 5.6 isn't listed on Amazon Bedrock, the Claude Mythos models aren't on Claude Platform on AWS, and the Claude Fable models aren't on Microsoft Foundry (hosted on Azure).